**Why is `access_transparency` missing from my response?**

*Hi all! I fetched our compliance settings from the Claude API hoping to see whether Access Transparency is on, but the field just isn't there. Is my call broken?*

Probably not. `GET /v1/organizations/compliance_settings` (a beta organization endpoint) includes `access_transparency` only when two conditions both hold: the request sends the header `anthropic-beta: efs-2026-10-01`, and Access Transparency is available to your organization. If either one fails, the field is omitted. Start by adding the header.

When it is present, the field is a `BetaAccessTransparency` object whose `type` is `"enabled"` or `"disabled"`, showing whether Access Transparency is on for the organization. The field is read-only, so it reports the status and is not something you set through Compliance Settings.